**Aren't Projects and Skills in Claude basically the same thing? Both just give it more context.**

Both do give Claude more context, but their purposes differ. The purpose of a Claude project is to store knowledge that Claude references: files you upload, such as project specs or research documents, which Claude draws on in that project's conversations. The purpose of a Skill is to define a process that Claude executes: the specific steps, order of operations and methodology you want followed every time. A short way to remember it is that projects store knowledge and Skills perform tasks. A set of meeting notes belongs in a project, while a method for structuring meeting notes in a specific format belongs in a Skill.